# Prompt review: a variance request for Claude Cowork

A colleague on the close team submitted this Claude Cowork prompt for review:

```
Write up this month's variances.
```

**Comment 1: There is no materiality line.** A materiality threshold separates the movements worth explaining from the ones that aren't. State one, such as "10% or $50K", and the narrative covers what matters and skips the rest.

**Comment 2: The reader is missing.** The same numbers get written differently for different people. Tell Claude that leadership is reading and it gives less line-level detail and more interpretation than an audit version would carry.

**Comment 3: Say where the result goes.** When a prompt names a specific file, Cowork edits that file. When it doesn't, Cowork creates a draft in the working folder (the folder on your machine that Cowork reads and writes) for you to audit.

The revised prompt:

```
Draft this month's variance commentary for the monthly review. Compare actuals to last month and to budget, and for every line that moved more than 10% or $50K explain what moved and why, in plain English for a leadership audience. Write it to the close folder.
```

**Two optional improvements.** First, put last quarter's commentary in the working folder. Cowork matches its structure and voice. Second, append this instruction:

```
flag any line where the driver isn't clear from the data
```

The flagged lines show you exactly where to dig before the monthly review.